**A user came back to a chat much later and cache diagnostics returned `previous_message_not_found`. Should I hunt for a prompt change?**

Not on that evidence. The type only says the Claude API holds no fingerprint (the stored hashes and token-count estimates used for comparing requests) for the `previous_message_id` you supplied. It is no sign that your request changed.

A long gap since the earlier request is one of three typical causes, and it fits your case, because fingerprints are kept for a limited time. The others are an earlier request that omitted the `diagnostics` object and one that came from a different workspace. For usable comparisons, include `diagnostics` on every turn and keep consecutive turns close together in time.